Claims data and care data in healthcare can be scattered, and one system uses Claude to convert them into clear next steps. In that system, no recommendation faces a member until a human has approved it. The system is UST CarePath, which the digital transformation company UST offers for healthcare, as described in claude.com's customer story about the company.